**Q: Two things about browsing tables through the Amazon Redshift Data API. Are the name filters regex or glob? And am I stuck with whichever database I connected to?**

The filters are neither regex nor glob. In the catalog actions, patterns such as `SchemaPattern` and `TablePattern` use SQL `LIKE` wildcards, which are `%` and `_`.

You are not limited to the database you connect through either. The `redshift-api` skill reference in Anthropic's claude-tag-plugins repository notes that `ListSchemas`, `ListTables` and `DescribeTable` accept a `ConnectedDatabase` field, which lets you browse a different database than the one you connect through (cross-database queries). `ListDatabases` is listed without that field.